**Code review: Python script that adds a Claude Tag CRM credential**

The script under review uses the beta Claude Tag API (Claude Enterprise organizations only) to store an `oauth2_jwt_bearer` credential in a Bundle.

```python
credential = client.beta.organization.claude_tag.bundles.credentials.create(
    "capp_011CZkZjLP1cWxj5EtMmdgbq",
    display_name="Customer records",
    allowed_hosts=["https://crm.example.com", "login.example.com"],
    path_prefixes=["/"],
    auth={
        "type": "oauth2_jwt_bearer",
        "private_key": Path("private-key.pem").read_text(),
        "token_endpoint": "https://login.example.com/oauth2/token",
        "issuer": "crm-client",
        "audience": "https://login.example.com",
    },
)
print(credential.id)
```

**Call shape: approved.** The Bundle ID comes first, the key file is read as text, and the returned object exposes `.id`.

**First host: must change.** An entry with a scheme is refused, and so is one with a port. Use `crm.example.com`. IP addresses, names without a dot and a lone `*` fail too.

**Second host: remove.** The call to the token endpoint comes from Claude Tag, not from Claude, so `login.example.com` isn't needed.

**Check the token response.** If this service returns an `instance_url`, as Salesforce does, only that URL's host can receive the access token. Add it to `allowed_hosts`; otherwise none of Claude's requests will carry the token.

**Path prefix: must change.** The API refuses `/` by itself, along with any prefix lacking a leading `/`. To cover every path, leave the field out or send an empty list; a JSON `null` is stored as an empty list. To narrow access, mind the trailing slash: `/v1/data` also catches `/v1/data-2`, whereas `/v1/data/` catches the paths below it and misses `/v1/data`. Restrict the secret at the CRM as well, since prefixes don't stand in for the service's own permissions.